**Reading an overnight digest, top to bottom**

The speed-to-lead skill in Anthropic's Small Business plugin includes a made-up digest, headed "Inbound — overnight, Jul 26–27", that shows what a business owner sees after a scheduled run.

*Opening line.* It reads `7 inquiries · median time to draft 4 minutes · oldest draft waiting 6 h 40 m`. The skill says to lead with these two times. Four minutes to a draft is its proof that the skill works overnight. The oldest-draft figure pushes the owner to approve the batch, and it is the number that keeps response time honest.

*🔥 Needs you now.* One lead appears, Marcus Ilo of Corwin & Bay, who has no cooling. The entry gives an action (call 503-555-0142) and says where and when the page went out: #sales-hot at 11:52 pm.

*✎ Drafted, waiting for approval.* Five drafts are listed. Three propose meeting times, one asks an unclear lead whether the job is commercial or residential, and one refers an out-of-scope lead to Basin Cooling.

*⚑ Held, no draft.* A message in this section gets no reply draft, and the owner is told to verify it by a channel on file. The sample entry is:

```
⚑ 1 held, no draft
   - "Terrance Bell" — asks you to pay a deposit to a new account today
     → sending domain is one letter off. Verify by the number on file.
```

*✓ Approved and sent since the last digest.* The count in this example is 0.

Those four sections always come in that order, after the line with the count and two times. The format ends with a slot for anything that was unavailable during the run.